**Q: I'm new to the Claude API and working in Python. Could someone show me a complete example of sending a PDF so that Claude tells me where its answers come from?**

The feature you want is citations, which makes Claude reference the parts of your document that back up its answer. Here is a full document block for a PDF with citations enabled, in Python:

```python
{
    "type": "document",
    "source": {
        "type": "base64",
        "media_type": "application/pdf",
        "data": file_bytes,
    },
    "title": "earth.pdf",
    "citations": { "enabled": True }
}
```

The `source` object describes the file: its type is `base64`, its media type is `application/pdf`, and `data` carries the file contents from your `file_bytes` variable. Outside `source`, `title` supplies a readable name and `citations` tells Claude to track where it finds information.